**The bundled `claude-api` skill in Claude Code 2.1.271**

`claude-api` is a skill bundled with Claude Code, and version 2.1.271 (September 14, 2026) updated it in two respects. The skill enabled `eager_input_streaming` on streaming custom tools. It also started deliverable-shaped Managed Agents work with `user.define_outcome`.